**"Manage connectors" and the Filesystem Server's tools in Claude Desktop**

"Manage connectors" in Claude Desktop leads to the connector list, where selecting "filesystem" shows the tools available from the Model Context Protocol (MCP) Filesystem Server. To get there after configuring the server and restarting the app, click the "Add files, connectors, and more /" indicator in the bottom-left corner of the conversation input box. Then move the mouse over "Connectors" and click "Manage connectors".